**`CLAUDE.md`, `references/` and `skills/` in Claude for Legal**

A Claude for Legal plugin's `CLAUDE.md` file and `references/` directory are where a team drops its terminology, house style and branded templates; the repository's README says the skills will pick them up. The `skills/` directory holds the skills themselves, each one a markdown file. A team can fork a skill for house style by editing its steps, its gates and its output format. Claude for Legal is Anthropic's `anthropics/claude-for-legal` repository.